**Which attribute to read: a guide to skills and tools in `anthropic_beta_agents`**

The Anthropic Terraform provider (`anthropics/anthropic`, public beta) includes the data source `anthropic_beta_agents`, which returns agents in its `items` list. The guide below matches common questions about an agent's skills and tools to the read-only attribute that answers them.

**If the question is about an agent's skills,** read `items.skills`, an Attributes List. Its entries offer two nested attributes, `anthropic` and `custom`.

**If the question is which skill, and at what version,** either branch is read in the same way. `items.skills.anthropic` has `skill_id` and `version`, and so does `items.skills.custom`. Both fields are Strings. Treat a skill's `version` as text, unlike the `version` of a predefined workflow agent (a saved agent that a workflow run's plan can use), which is a Number.

**If the question is about an agent's tools,** read `items.tools`, also an Attributes List. Here an entry has three nested attributes instead of two: `agent_toolset_20260401`, `custom` and `mcp_toolset`. The name `custom` occurs under both lists, so `items.skills.custom` and `items.tools.custom` are separate attributes.

**If the question is about default settings for agent tools,** read `items.tools.agent_toolset_20260401.default_config`. It is of type Attributes and holds the resolved default configuration for agent tools.

**If the question is about the configs of individual tools,** read `items.tools.agent_toolset_20260401.configs`, an Attributes List. It and `default_config` are the only two attributes of `agent_toolset_20260401`.